**Q: We want our Zoom App's data shared between breakout rooms. My assumption is that this should go through our own server. Is that what the Zoom plugin for Claude suggests?**

Yes. The breakout room guide in the Zoom plugin (in the `anthropics/knowledge-work-plugins` repository) recommends using your app's own backend to sync state across rooms. In its example, the frontend registers on room entry by POSTing two IDs to `/api/room/register`:

```javascript
async function registerRoom() {
  const { meetingUUID } = await zoomSdk.getMeetingUUID();
  const context = await zoomSdk.getMeetingContext();

  await fetch('/api/room/register', {
    method: 'POST',
    headers: { 'Content-Type': 'application/json' },
    body: JSON.stringify({
      roomUUID: meetingUUID,
      parentUUID: context.parentUUID || meetingUUID,
    })
  });
}
```

`roomUUID` carries the current room's `meetingUUID`. `parentUUID` is the original meeting's UUID, which links breakout rooms to the main meeting, and it falls back to `meetingUUID` because it is null in the main room.